# Decision guide: which message carries an async tool's late result?

On the Claude API, async tools let you answer a slow custom tool call with a running result (`"status": "running"`) and send its output afterward as a late result, a `tool_result` block with the original `tool_use_id`. The model must support async tools. When output becomes ready, three questions settle where it goes.

**Is a request in flight?** If so, hold the output and include it in the message after the response arrives. Two results for the same call require a response from Claude between them. Adding an extra `user` message is no substitute, because the API merges adjacent `user` messages.

**What did Claude's last response do?**

| Last response | Placement of the late result |
| --- | --- |
| Called tools, including `wait` | In the message that answers those calls |
| Ended the turn with content | It can be the whole message |
| Ended the turn with empty `content` | The whole-message option doesn't apply, and the empty response is left out of `messages` |
| Has a server tool or MCP connector call without a result | Separate rules for server tools apply |

**Did the user write while you waited after the turn ended?**

- With nothing ready, forward the user's message as you normally would. The async call remains running.
- With a result ready, build one message that has the result first and the user's text after it.
- With a result ready on Claude Haiku 5.5, use two requests. Send the result by itself, get Claude's response, and then send the user's text. Claude Haiku 5.5 is more likely to disregard a late result that shares a message with user text.

The combined form from the second case looks like this:

```json
{ "role": "user", "content": [
  { "type": "tool_result", "tool_use_id": "toolu_01", "content": "227 passed, 1 failed: test_login" },
  { "type": "text", "text": "How did the tests go?" }
] }
```